**Q: My understanding is that the ip-legal triage only treats reverse engineering as a defense when it was done lawfully. Correct? And how does it handle accidental leaks?**

That is correct. The infringement-triage skill in Anthropic's claude-for-legal repository describes reverse engineering as "a defense if the means were lawful," and tells Claude to flag whether reverse engineering is plausible on the facts. For inadvertent disclosure of a trade secret, the skill poses two questions. Was the disclosure made by a person with a duty? Did the recipient know, or have reason to know, of the breach? Both points are part of the misappropriation analysis in trade secret mode, and both produce flags for an attorney rather than conclusions.